**Q: My harness fixes for Claude's preserved thinking are done. For the final eval run I should switch `drop_block` off, right, since nothing should break now?**

Keep it on. Arm 3 of the three-arm validation protocol is the harness after its history-editing fixes, run again with `drop_block` set in the eval runner's configuration. On Claude API models with preserved thinking, such as Claude Fable 5.1, that setting drops `thinking` blocks invalidated by edits to earlier turns instead of failing the request.

Arm 2 ran your unfixed harness the same way, so the two runs each produce a drop count that you report side by side. Use the same frozen inputs as the other arms. The target for Arm 3 is no `prefix_binding_mismatch` entries on the test slice and a score within noise of Arm 1's baseline.